# Troubleshooting: Claude Code won't start under an organization's managed settings

**Symptom.** A TypeScript Agent SDK application gets an `error_during_execution` result with `startup_failure_reason` set (Agent SDK v0.3.274 or later; set `CLAUDE_CODE_STARTUP_FAILURE_RESULTS` to `1` in `env` to receive it for every value). Match the value below.

**Credentials and the organization pin**

* `org_pin_api_key_conflict`: managed settings require a first-party or Cloud gateway sign-in, yet an API key, auth token, or `apiKeyHelper` is configured.
* `org_verify_failed`: the sign-in's organization couldn't be checked against the pin. A network failure or a revoked token can cause this.
* `org_pin_mismatch`: the sign-in belongs to an organization the pin doesn't allow.

**A setup that breaks policy**

* `provider_not_allowed` (Claude Code v2.1.285 or later): managed settings list the API providers this machine may use, and the session targets an unlisted provider or an endpoint the settings don't pin.
* `sideload_flags_disabled` (TypeScript Agent SDK v0.3.331 and Claude Code v2.1.331 or later): a flag or launch option violates managed `disableSideloadFlags`.

**Settings that are unusable or missing**

* `managed_settings_invalid`: the managed policy settings couldn't be read, the pin names no organization, or managed model restrictions leave the Default option without a permitted model.
* `remote_settings_required_unavailable`: managed settings the organization requires couldn't be loaded.
* `org_config_required_unavailable` (Agent SDK v0.3.293 or later): the session needs the organization's policies and managed settings before starting, and loading failed, for example through a network failure or an Anthropic server error.
* `org_config_refused` (Agent SDK v0.3.293 or later): Anthropic refused to provide them for this sign-in. The sign-in may have expired or been revoked, or the organization may not allow Claude Code for this account.